An automated dependency bot opens a pull request that moves a moving-company quote assistant to a new major version of its Anthropic SDK. The assistant reaches Claude through Google Cloud, and its maintainer is tempted to close the request and pin the old version indefinitely.

Pinning is the wrong direction for Claude Models on Google Cloud (Anthropic managed), where the latest release of each SDK is the one to use. The caution has a basis, though. The newest major versions send API version `2026-10-21`, and that version rejects some requests that older code sends. A call that worked before the upgrade may be refused afterwards with no edit to the application.

The maintainer should take the upgrade, compare the assistant's requests with Anthropic's API version migration guidance, and change the affected ones before deploying. These Google Cloud clients, such as `AnthropicGoogleCloud` in Python and TypeScript, are also in beta.